JIT and SCIM are ways for an identity provider to provision users into a Claude Enterprise organization automatically. An organization that uses either of them cannot create invites through the Admin API. For such an organization, `POST /v1/organizations/invites`, the endpoint that normally sends an invitation email, is not a way to add people.